Yuki faces a migration that touches hundreds of modules in a large repository. Working through them one at a time in a single Claude Code conversation feels slow, and she has started opening extra terminal windows and coordinating them herself with a spreadsheet.

Dynamic workflows in Claude Code are the feature to look at: they are used to orchestrate many subagents at once. Subagents are the additional agents that take on parts of a larger task, so a job with many pieces, like Yuki's migration, is the kind where orchestrating them matters. To see the feature in practice, she can read the blog post "A harness for every task", in which the Claude Code team describes how it uses dynamic workflows. The post is at https://claude.com/blog/a-harness-for-every-task-dynamic-workflows-in-claude-code.